**Q: Inputs and outputs for the financial modeling step of the initiating-coverage skill?**

A: Financial Modeling is Task 2 of the five tasks in the initiating-coverage skill, part of the equity-research plugin in anthropics/financial-services. Its prerequisite is a 10-K or access to the company's financials. Its output is a projection model delivered as an Excel file (.xlsx) with 6 tabs, and the skill tells Claude to deliver that file and nothing else. The workbook matters later in the workflow: Task 3, Valuation Analysis, requires the Task 2 model and adds its own Excel tabs to the same file.